A developer who wants API client code with proper error handling and authentication flows ready for production can start from a description of the integration. That is the workflow Anthropic set out on October 27, 2025, in "How to integrate APIs seamlessly": the developer states what integration is wanted, and the tool that generates the clients is Claude Code, which runs as an agent in the terminal.